**Seeing which tools an MCP server offers**

To view the tools of a Model Context Protocol (MCP) server in version 2 of the MCP Inspector, a developer opens the Tools tab, and the list is there with no button to press. The inspector comes with the Python MCP SDK, and version 2 is what the `mcp dev` command now launches. Version 1 needed one extra click before the tools appeared, on a button labeled "List Tools".